**We tried Claude's enterprise search for a month and decided against it. If we just stop using it, will it drop off everyone's account?**

No, it stays until someone removes it. Once the enterprise search project has been set up for a Team or Enterprise organization, taking it out of users' accounts requires an Owner to disable the feature manually for the whole organization. The Owner locates "Ask Your Org" and clicks the "Disable" button, which turns the feature off. If you aren't an Owner yourself, ask one to do this, because the removal is an Owner action that applies organization-wide.